`evaluated_permission` (Java, PHP: `evaluatedPermission`; C#, Go: `EvaluatedPermission`) with the value `ask` marks one set of calls to collect after reconnecting to a Claude Managed Agents session with async tools (beta). Custom tool calls form the other set. Keep a single entry per call, since the primary thread lists its subagents' calls as well. Then remove any call with a result on the thread that made it, along with any built-in or MCP call that has a confirmation on that thread.